A marketing agency's operations manager opens the weekly adoption chart and finds half the bars labeled with strings of characters nobody recognizes.

The chart plots `skill_name` from the Claude API's Get Skill Usage endpoint, `GET /v1/organizations/analytics/skills` (Claude Enterprise plan, API key with the `read:analytics` scope). That field is the name of the skill, but it can be an opaque skill id for user and organization skill types and for plugin-delivered skills.

For such rows, `skill_display_name` supplies a human-readable name. Organization-shared skills resolve to one, as do skills delivered by the organization's own plugins, meaning its plugin marketplaces and its library. The fix is to label each bar with `skill_display_name` when it has a value and fall back to `skill_name` when it is null. Some ids will remain, because members' own skills generally stay unnamed and resolution may not be enabled for the organization.